**Identifier, unsent output, then the stop notice**

Three pieces in a fixed order tell Claude about async work that was interrupted on the Claude API. The application opens with an identifier for the work, a job ID for example. It follows with output that Claude hasn't yet received, if there is any. It finishes with the sentences that mark the outcome as unknown:

```text
This tool call was stopped before it finished. Its outcome is unknown.
```

Together these pieces form the `content` of a `failed` result, which is how an application ends an async tool call early.